No Specification Enhancement Proposal (SEP) for the Model Context Protocol (MCP) can be accepted until it has a working prototype. MCP gives more weight to implementations that work and to evidence drawn from real usage than to theoretical debate or hypothetical argument, and it encourages prototyping in place of design by committee. The name of this design principle is "demonstration over deliberation."